Work started in the Claude Desktop app sometimes needs a website, for example a form that has to be filled out. You can stay in the same window while Claude opens Chrome itself and handles the clicking and typing as a human user would. This applies to chats, tasks, and sessions across Chat, Claude Cowork, and Claude Code. What makes it possible is connecting Claude in Chrome, the paid-plan browser extension, which carries risk because Claude interacts with sites on your behalf.